`send_message` is a tool defined in the Claude Cookbook's async multi-agent orchestration recipe (Python) that lets one agent message one or more others. It requires two inputs: `recipient_ids`, an array of strings with at least one item, and `content`, a string.

```python
"input_schema": {
    "type": "object",
    "properties": {
        "recipient_ids": {"type": "array", "items": {"type": "string"}, "minItems": 1},
        "content": {"type": "string"},
    },
    "required": ["recipient_ids", "content"],
},
```

The message shows up appended to each recipient's next tool result. No other channel between agents exists, since plain text in an agent's turn goes nowhere.